Mei maintains a Model Context Protocol (MCP) extension whose proposal to advance in maturity has gone through. Her instinct is to edit a status line at the top of the document and merge it with a fellow maintainer's approval.

SEP-3392 (Extension Lifecycle, created 2026-09-25) handles this as a move. A stage change relocates the specification from one stage directory to another, for instance from `specification/experimental/` to `specification/beta/`, or to `specification/archived/`. As an Extension Maintainer (a person listed in `MAINTAINERS.md`), Mei opens a pull request that makes the move and links the SEP that the change requires, if any. A Core Maintainer approves it. No other change to an extension repository needs Core Maintainer approval.

One chore follows. GitHub does not redirect a moved path, so Mei and the other Extension Maintainers update the links that the move breaks.